**Q: Claude Code has three permission modes, right? Manual, accept edits and plan. Those are the ones I've been using.**

Those three cover everyday, hands-on work, but Claude Code has six permission modes in total: Manual, Accept edits, Plan, Auto, Don't ask, and Bypass permissions. A permission mode sets what Claude can run without stopping for your approval.

What separates them is where the boundary falls between actions that run freely and actions that need your sign-off. Manual sits at the cautious end, with only reads running unprompted. Bypass permissions sits at the other end, skipping all checks, and belongs only inside an isolated container or virtual machine. The three you haven't met, Auto, Don't ask and Bypass permissions, are the ones for hands-off use.